**`subject_prefix` and `audience` side by side**

`subject_prefix` and `audience` are the two checks in the `match` block of a Claude API Workload Identity Federation rule for EKS. The first is compared with the Kubernetes `sub` claim, and the second is set to `https://api.anthropic.com`. To satisfy `audience`, the pod projects a dedicated service-account token rather than reusing the default `sts.amazonaws.com` token from IRSA (IAM roles for service accounts).

```json
"match": {
  "subject_prefix": "system:serviceaccount:inference:inference-worker",
  "audience": "https://api.anthropic.com"
}
```